ipTM (also written i_pTM) is a confidence score for a predicted complex that the binder-gauntlet thresholds reference treats as a binary binder/non-binder predictor. Citing the BindCraft paper (Pacesa et al., Nature 2025), the reference quotes that ipTM "does not correlate with the interaction affinity", and it calls such filters pass/fail enrichers, not affinity predictors. The Adaptyv EGFR competition organisers' round-2 analysis found no significant correlation between measured KD (dissociation constant) and any ranking metric, namely ipTM, iPAE and ESM2 pseudo-log-likelihood.